**Q: How can we stop a managed laptop from accepting settings from some other company's Enterprise Admin Console organization?**

Use the managed setting `allowedAdminConsoleOrgUUIDs`, available in Claude Code v2.1.336 or later. It names the Enterprise Admin Console organizations whose settings the machine accepts at developer sign-in. An attempt to sign in to an Enterprise Admin Console organization outside the list is refused.

The value is either a single UUID string or an array of them, and the key is unset by default:

```json
{
  "allowedAdminConsoleOrgUUIDs": ["xxxxxxxx-xxxx-xxxx-xxxx-xxxxxxxxxxxx"]
}
```

Logins through claude.ai or Claude Console aren't limited by this key. Place it in the MDM policy when the machine has one, and in a managed settings file otherwise.